**Seeing which groups gained or lost Claude Code team-memory access**

Changes to the groups on the access control list (ACL) for Claude Code team memory are visible in the Claude Compliance API. Each event names the RBAC group by its tagged ID in `group_id` and states what happened in `action`, and both fields are required. Adding a group and updating one share the value `"set"`, taking a group off yields `"removed"`, and `"unspecified"` is the remaining value. These events come from `GET /v1/compliance/activities` with the type `claude_code_team_memory_acl_updated`.